A paralegal is building a list of agencies to follow and needs the identifier each one uses in the federal rule database. One agency on his list is Californian.

The `reg-feed-watcher` skill (regulatory-legal plugin, anthropics/claude-for-legal) queries the Federal Register API by agency slug and lists these for common regulators:

| Regulator | API slug |
|---|---|
| FTC | federal-trade-commission |
| SEC | securities-and-exchange-commission |
| CFPB | consumer-financial-protection-bureau |
| DOL | labor-department |
| HHS | health-and-human-services-department |
| FCC | federal-communications-commission |

California's CPPA has no slug in the skill's table. It is RSS only, at cppa.ca.gov/feed. For any regulator not listed, the skill says to check federalregister.gov/agencies for the correct slug, or to fall back to direct RSS.